The prove lever, the part of Anthropic's framework for Claude Code on Google Cloud that maps usage to ROI, draws two of its metric types from different places. Adoption and usage metrics cover activated users and their weekly and daily usage, and they reveal depth of use, retention over time and who the power users are; all are derived from Claude Code's OpenTelemetry (OTel) data. Satisfaction metrics cover happiness with Claude Code, perceived time savings, confidence in output and friction. These come from a short survey run before and after rollout, followed by ongoing user check-ins.